**Why bootstrap-delivered SSH connections wait for user approval**

SSH connections for Code that reach Claude Desktop on 3P (third-party) from a bootstrap server take effect only once the user approves them. The exception is a server whose address was set by machine-scoped device management, and `trustBootstrapDelivery` can override the default. Approval is not involved when the connections come from an MDM profile, the Enterprise Admin Console or the local configuration file. The key carrying these connections, and subject to this consent rule, is `sshConfigs`.